Under `safeguards-data/`, five IAM roles keep the permissions they have on the matching prefixes elsewhere in an Amazon S3 bucket for Enterprise Frontier Safeguards (beta) customer-owned storage. The roles are `ingest`, `read`, `maintenance`, `media-erasure` and `verify`. A permission on `slab/`, for example, applies to `safeguards-data/slab/` too. The bucket's lifecycle rules and its bucket policy also cover these prefixes.